**`client_tool_results` came back null on my `anthropic_beta_bedrock_agent` data source. That means links returned by my custom tools are blocked from web_fetch, right?**

No, null means the opposite. In the Anthropic Terraform provider's `anthropic_beta_bedrock_agent` data source, which reads a Managed Agents agent on Amazon Bedrock, the attribute `tools.agent_toolset_20260401.configs.web_fetch.url_sources.client_tool_results` states which custom tools' results contribute URLs that the web_fetch tool may fetch. It is null when it has not been set, and in that state the results of every custom tool are allowed to contribute URLs. The form that allows no tool's results is "none", one of the attribute's four nested options alongside `all`, `except` and `only`.